For construction takeoff and estimating, the Claude marketplace lists a plugin marked "Anthropic verified". A company called Assemble Pro makes it, and the plugin goes by the same name, Assemble Pro. Someone browsing the marketplace's plugins for a construction estimating tool will find it described under that heading of takeoff and estimating, with Assemble Pro credited as its maker.